**Asked for hands-off, got prompts**

Noah, a graduate student, started Claude Code this way before a long cleanup of his analysis scripts:

```bash
claude --permission-mode auto
```

He came back to find a permission prompt waiting and the session in Manual mode, where Claude asks before most edits, commands and network access.

Claude Code falls back like this when auto mode, in which a classifier model reviews actions, is selected but isn't available to the session. The fallback applies whether the flag, a settings file or the built-in default selected `auto`.

Auto mode is unavailable when the session doesn't meet its availability requirements, or when Anthropic has temporarily turned it off server-side. Noah can check two of those requirements himself: whether a settings file turns auto mode off, and whether his model supports it.